**What is the Lua LSP thing in the Claude marketplace?**

Lua LSP is a plugin for Claude Code, listed in the Claude marketplace at claude.com/marketplace/plugins/lua-lsp with the tagline "Lua language server for code intelligence." Its job is to integrate the Lua Language Server with Claude Code so that Claude can give intelligent code assistance for Lua development. With the plugin in place, Claude has language server features to draw on when it works in a Lua project, among them go-to-definition, code completion and diagnostics. The marketplace listing also carries a link for viewing the plugin's source.